Ravi is coding through his company's Claude apps gateway, which routes to a cloud provider, and all he sees is `upstream rate limit exceeded`. He asks the gateway's operator, Ingrid, where the detailed message went.

It is in the gateway's operational log. Upstreams other than `provider: anthropic` can name account IDs, role ARNs and project IDs in their error text. The gateway records that full text in the operational log, and for any status besides `400` and `413` it shows the developer generic copy for that status. Ravi's message is the generic copy for a `429`. Ingrid opens the operational log to read what the provider actually said.

Had the request gone to an Anthropic API upstream, the error body would have reached Ravi unchanged. In either case, when the gateway returns an upstream's response, it keeps the upstream's status code.